**Q: For a patent chart in claude-for-legal's `/claim-chart`, the patent's claims and the accused product are all Claude needs, correct?**

No, the list is longer. In patent mode, the `/claim-chart` skill in the litigation-legal plugin has Claude load the patent, the asserted claims and the specification, along with the prosecution history if it is available. It also calls for the material the claims are mapped against, which is either the accused-product material or the prior art reference. Lastly, Claude is told to load any Markman order (the court's claim construction order) or any constructions the parties have stipulated to.